**What the GitHub workflow itself must ask for when federating with Anthropic**

Workload identity federation is not configured entirely on the Anthropic side. The GitHub Actions workflow requests a token for a particular audience, and that value has to agree with the Claude Admin API rule. If the rule was created with `https://api.anthropic.com` as its audience, the workflow must request `https://api.anthropic.com` too. The value to compare against is the `audience` entry in the rule's `match`, set in Python through `federation.rules.create()`.

```python
match = {
    "audience": "https://api.anthropic.com",
    "claims": {"repository_id": "<repo-id>", "repository_owner_id": "<owner-id>",
               "ref": "refs/heads/main", "event_name": "push"},
}
```